A grant writer was invited by a partner nonprofit to a proposal draft made with Claude Docs. She has been copying paragraphs into a separate Claude chat to get help, then carrying the results back by hand.

The copying isn't necessary. Someone invited to a doc made with Claude Docs can ask Claude to work on it with them. She clicks "Start chat" at the top of the doc, and once she has started a chat, the button reads "Chat."

Two details shape what happens next. Claude can do some of what her access allows, so the level she was given (Viewer, Commenter, or Editor) matters. What Claude reads from the doc becomes part of a chat in her own account. The email invitations that gave her access are a beta feature.